One typed decoder handles every login token in a carpool-matching service, and it marks every field as required. Tokens from a rider's first Claude login decode cleanly. Tokens from a background renewal fail with "missing field" errors.

This is expected in signing in with Claude, which is in beta and can change. An ID token returned by a refresh (a token request with `grant_type` set to `refresh_token`) has fewer claims than one from a sign-in. It lacks these four:

- `nonce`, the value sent in the authorization request
- `auth_time`, when the person last authenticated to Claude
- `email_verified`
- `amr`, how the person signed in to Claude

Make those fields optional, or use a second decoder for refreshed tokens. Don't check `nonce` on a refreshed ID token. The `sub` claim is still there and unchanged, so the rider stays identifiable.